# StockPilot before and after decomposition

In the StockPilot workshop from Code with Claude 2026, participants take an overgrown inventory agent and break it into skills (instructions that the agent reads on demand), code execution and, where they judge it useful, a subagent (a separate agent with its own context window and goal). The workshop reports these measured results:

| Measure | Before | After |
|---|---|---|
| Eval score | 71% | 92% |
| F1 daily sweep | 488s, 102 tool calls | ~100s, 3 scripts |
| System prompt | 402 lines | 15 lines, plus 400 lines of skills |
| Hardcoded subagents | 3 | 0 |

The score gain comes with a caveat. LLM variance is ±8 points per run, so a participant's own numbers can differ; the ranges are recorded in `evals/reference_scores.json`.

F1 is the daily low-stock sweep. The original agent needed 102 tool calls and 488 seconds to work through it, while the decomposed agent ran 3 scripts and finished in about 100 seconds.

The prompt row can be misread as a large deletion. What the workshop says is, "The knowledge didn't shrink — 402 prompt lines became 400 skill lines." The change is in timing: the skill text is loaded when it is needed, and the system prompt that remains is 15 lines long.

In the last row, zero hardcoded subagents does not mean that the agent can never hand work off. The three fixed subagents were removed, and delegation became a decision made at runtime.